Rafael coaches an amateur cycling club and is about to ask the Claude app for a spreadsheet comparing training camp locations. He has opened enough shared spreadsheets with chopped-off sentences and photos sitting on top of numbers that he wants this one right the first time.

A layout quality check in the prompt helps. Rafael adds this sentence to his request: "Make sure column widths and row heights accommodate the content, and images are properly sized as small thumbnails that don't overlap text." A shorter addition is "verify everything displays correctly." Such wording prompts Claude to review its own spreadsheet before finishing. It helps Claude catch text that gets cut off, images that cover data, and cells that are too cramped or too spacious, all before Rafael opens the file.